**Handoff ticket: who does what when a Cloud Run service federates to the Claude API**

Workload Identity Federation (WIF) gives a Google Cloud workload a short-lived Claude API access token in return for a Google-signed identity token. This ticket splits the work for a service called `my-service` among three owners.

**Google Cloud administrator.** Confirm that the project has the workload running, then give it a user-managed Google service account. The Compute Engine default service account is not the right identity for this setup, so use a dedicated one. Attach it at deploy time:

```bash
gcloud run deploy my-service \
  --service-account inference-worker@my-project.iam.gserviceaccount.com
```

The Google-side task ends there. Google issues identity tokens automatically to a workload that has an attached service account, and Cloud Run, Cloud Functions, App Engine and Compute Engine (GCE) have nothing further to switch on.

**Anthropic organization administrator.** Check first that your Claude Console permissions cover creating all three resource types: service accounts, federation issuers, and federation rules. You own the first two stages of the federation:

1. Register Google's issuer, `https://accounts.google.com`, with Anthropic.
2. Bind the Google service account `inference-worker@my-project.iam.gserviceaccount.com` to an Anthropic service account.

**Application developer.** The third stage is yours. At runtime the service obtains its Google identity token, exchanges it for a short-lived Claude API access token, and uses that access token for Claude API calls.

Two different things are called a service account in this ticket. The Google one is attached to the Cloud Run service, and the Anthropic one is created in the Claude Console.